A business owner reads the top of a report and acts on it, so the most urgent inquiries have to be there. If they are mixed into a time-ordered log with no sorting, the report has failed at the one thing it exists to do. Hot leads therefore open the summary every time, including runs in which every other section is empty. This ordering rule governs the scheduled-run digest of speed-to-lead, a skill in Anthropic's Small Business plugin.